A site reliability engineer wrote an alert for an agent on the Claude TypeScript Agent SDK. The alert lists the agent's scheduled jobs and fires when a job's next run time lies before the moment of listing. A backup check missed its slot, yet the alert stayed silent.

His comparison can't trigger, because of how the `CronList` tool reports `nextFireAt`. The field is a job's next run time in epoch milliseconds, with jitter (a shift in the scheduled time) included. No value is earlier than the `CronList` call itself. A job whose time passed without a run carries the time of the call, so an overdue job looks due now and never shows a past timestamp.

`nextFireAt` is optional on each entry of the `jobs` array. It requires TypeScript Agent SDK v0.3.299 or later and Claude Code v2.1.299 or later.